The seed list in a garden center's inventory program barely budges when the agent asks to move down by 3, because the executor reads that number as pixels. The agent also keeps fumbling the category dropdown.

In Claude's `computer_toolset_20260801` computer use toolset, the `scroll` member counts `scroll_amount` in scroll-wheel clicks. Its `scroll_direction` is `"up"`, `"down"`, `"left"` or `"right"`.

```json
{
  "type": "tool_use",
  "id": "toolu_01Yc5h8UmZ2xNv4qA7bP9fRd",
  "name": "scroll",
  "toolset_name": "computer",
  "input": {
    "coordinate": [500, 400],
    "scroll_direction": "down",
    "scroll_amount": 3
  }
}
```

The executor should turn the wheel three clicks at `[500, 400]`.

The dropdown is a prompting matter. Elements such as dropdowns and scrollbars might be tricky for a computer use model such as Claude Opus 5.5 to manipulate with mouse movements. When that happens, try prompting it to use keyboard shortcuts.